Quran.ai is a plugin listed in the Claude marketplace on claude.com. Its listing describes quran.ai as "the official quran.com AI study companion from Quran Foundation (quran.org)" and presents it as something to use for any question about the Quran. The description ties the plugin to two sites: quran.com, whose official companion it is said to be, and quran.org, the address given for Quran Foundation.